**`/feedback`, `/bug` and `/share` under organization policy**

The Claude Code commands `/feedback`, `/bug` and `/share` can each be disabled by an organization's policy. Running `/feedback` while it is disabled produces `/feedback is disabled by your organization's policy`. The other two commands produce the same message with their own name in place of `/feedback`. The wording identifies the organization's policy as the cause of the refusal.